**`sandboxes/image/Dockerfile`**

`sandboxes/image/Dockerfile`, in the `anthropics/anthropic-cli` repository, builds the sandbox image for Claude Managed Agents self-hosted sandboxes. It pins a release of the `ant` CLI that meets the worker's minimum of 1.32.0, so an image built with the pinned release has a worker version that the Kubernetes recipe accepts. Changing the build to an `ANT_VERSION` older than 1.32.0 yields an image whose worker refuses to start.